# How to move a project to Claude Opus 5.6

Claude Opus 5.6 was released on December 21, 2026 and carries the status Active (latest). Its retirement will come no sooner than December 21, 2027. These steps use the `/claude-api` command, which lets Claude help with the move.

**1. List the breakage first.** This request asks for a report and leaves the code untouched:

```text
/claude-api list what breaks moving to claude-opus-5-6. Don’t edit code.
```

**2. Migrate the project.**

```text
/claude-api migrate this project to claude-opus-5-6
```

**3. Update the prompts.** The second sentence limits the fixes to behavior you have confirmed:

```text
/claude-api update this project’s prompts for claude-opus-5-6. Only fix behavior that I confirm.
```

**4. Check the model ID for each platform you deploy to.** Five platforms share one ID, and Amazon Bedrock has its own:

| Platform | Model ID |
| :-- | :-- |
| Claude API | `claude-opus-5-6` |
| Claude Platform on AWS | `claude-opus-5-6` |
| Microsoft Foundry | `claude-opus-5-6` |
| Claude Models on Google Cloud (Google managed) | `claude-opus-5-6` |
| Claude Models on Google Cloud (Anthropic managed) | `claude-opus-5-6` |
| Amazon Bedrock (bedrock-runtime) | `global.anthropic.claude-opus-5-6` |

Both Claude Platform on AWS and Amazon Bedrock are AWS-related, yet only Bedrock takes the `global.anthropic.` prefix.

**5. On Microsoft Foundry, confirm the hosting option.** Claude Opus 5.6 requires **Hosted on Anthropic** there.

If you have no existing project to migrate, the same command can start a new one:

```text
/claude-api build a small app that uses claude-opus-5-6
```